A data team's sessions always open with a warehouse query, and the warehouse tools live on an HTTP MCP server, a Model Context Protocol server that gives Claude tools. Marcus, who operates the team's Claude Code self-hosted environment (public beta on Team and Enterprise plans), wants them ready from the first message.

HTTP and SSE servers normally connect in the background. The startup wait changes that: before the tool list is first taken, the session waits up to 5 seconds by default for an HTTP or SSE server whose entry sets `alwaysLoad: true`. To wait for all servers, Marcus sets `MCP_CONNECTION_NONBLOCKING=0` in the environment of the runner, the process that executes sessions on his hosts. `MCP_CONNECT_TIMEOUT_MS` replaces the 5-second default. The cost is that the session is slower to initialize while it waits.